**Is content from Google Docs, Sheets, or Slides used for training?**

Anthropic's models are not trained on what you send through the Claude sidebar in Docs, Sheets, or Slides, which consists of open-file content, messages, and attachments. The governing terms depend on the plan: Pro, Max, and Ultra fall under the Consumer Terms and Privacy Policy, while Team and Enterprise fall under the Commercial Terms and Data Processing Addendum. For this beta extension, Claude for Google Workspace, data from Google Workspace APIs is used in line with the Google API Services User Data Policy and its Limited Use requirements.